The KYC Screener plugin for Claude, whose name refers to know-your-customer checks, comes with four named parts. Three are skills: `kyc-doc-parse`, `kyc-rules` and `xlsx-author`. The fourth is a component named `kyc-screener`, which shares its name with the plugin. All four appear under "What's included" on the plugin's Claude marketplace listing, each with a short description of what it does.